Before a claimed option interaction can appear in the report or its counts, it must be confirmed by an agent that has seen neither the trace nor the notes behind it. That agent works from three inputs: the affected enforcement point (where the security check executes), the claimed joint effect, and the exact option names and values. Items it refutes or leaves unresolved are kept in a separate record. The same review applies to byproducts like a likely vulnerability or an undocumented single-option disable. The configuration interaction audit in the Claude Security plugin for Claude Code calls this reviewer the clean agent.